**Where Claude Code doesn't update plugins automatically**

Tasks and Chat conversations in Claude Desktop on third-party (3P) get no automatic plugin updates from Claude Code. Several kinds of Code session are exempt as well. Every Code session is exempt if `inferenceGatewayAuthScheme` has the value `x-api-key`. So are sessions started by the organization's launcher, provided that it passes on the environment variables it receives. SSH and WSL sessions are exempt on versions earlier than 20.3155.0, or earlier than 19.39161.0 with the Enterprise Admin Console. The exemption for these Code sessions ends once `FORCE_AUTOUPDATE_PLUGINS` is set.